The lead-finder skill in Anthropic's Small Business plugin names four places to discover contacts when no data provider is available. The first is the team and about pages on a company's website, and the second is public filings that name officers. The third is association member listings, which often include a named contact. The fourth is review responses, which are frequently signed by the owner of the business.